The developer of a gardening-advice chatbot had pinned its model requests to `"us"`. Later he lowered how hard the model works by sending `{"id": "claude-opus-5-6", "effort": "low"}` as the new model setting, and the pin was gone.

Claude Managed Agents stores that pin as `inference_geo`, nested inside the agent's `model` object. When an agent update supplies `model`, every field in it other than `effort` is replaced along with the object. Supplying `model` without `inference_geo` therefore clears the agent's inference geo pin, and each model request then follows the workspace's default inference geo at the time it is served.

To keep the pin, he repeats it whenever he sends `model`:

```
POST /v1/agents/{id}

{"model": {"id": "claude-opus-5-6", "effort": "low", "inference_geo": "us"}}
```

An update that leaves out `model` entirely preserves it, pin included, because omitted fields are preserved.